Teams that reach Claude through a cloud provider get the same stable status for non-English work as teams that call the Claude API directly. On the Amazon side this covers Amazon Bedrock, Amazon Bedrock (bedrock-runtime) and Claude Platform on AWS. On Google Cloud it covers both the Anthropic managed and the Google managed versions of Claude Models on Google Cloud. Microsoft Foundry completes the list. The capability marked stable in all of these places is Claude's multilingual support.